**`/btw` and the side chat shortcuts in Claude Desktop**

`/btw`, typed in the prompt box of the Claude Desktop Code tab, opens a side chat, where you ask Claude about the session apart from the main conversation.

```
/btw
```

The keyboard equivalents are **Cmd+;** on macOS and **Ctrl+;** on Windows. Side chats work in four kinds of session: local, SSH, WSL, and cloud.